An operations lead at a logistics firm rolled out a Claude plugin for shipment summaries and now has to tell her director how many colleagues actually picked it up. Her plan was to post a poll in the team chat.

On Team and Enterprise plans, the plugin's page in Claude already reports this as **Adoption**: the number of people in her organization who used the plugin in the last 30 days. She opens the plugin's page and reads the figure there.

Two caveats belong in her report. Adoption updates daily, so people who started this morning may not show yet. And usage from older versions of Claude Code and the Claude desktop app may not be counted, which can make the number lower than real use.